The "day zero" prototype is built in Step 06 of Anthropic's forward deployed engineering (FDE) agent playbook. The first agent spec behind it draws on the standard operating procedure (SOP) and the Agent Requirement Document (ARD) produced in discovery. The prototype brings together four building blocks: the system prompt, the skills that capture how the work is done, the tools that reach company systems, and the knowledge the agent draws on. The team refines these same pieces later, during hillclimbing against evals.